**Q: Porting our Claude Tag tooling from Python to Ruby and Go. What are the match fields called there when I flip a domain entry's action?**

Switching a domain entry between allow and block in the Claude Tag API (beta, Claude Enterprise organizations only) requires `ports`, `methods`, and `path_patterns` inside `match`, sent with the new `action`. Several Anthropic SDKs rename these fields:

| API name | SDK names |
| --- | --- |
| `match` | `Match` (C#, Go), `request_match` (Rust) |
| `ports` | `Ports` (C#, Go) |
| `methods` | `Methods` (C#, Go), `http_methods` (Ruby) |
| `path_patterns` | `pathPatterns` (Java, PHP), `PathPatterns` (C#, Go) |

For your Ruby port, the one to watch is `http_methods`. In Go, use `Match`, `Ports`, `Methods`, and `PathPatterns`, and note that `action` becomes `Action` in both C# and Go. Omitting the three fields during a switch returns `400` with no error code.